The back end of a dental appointment reminder service now signs in as its newly chosen machine account, yet it still can't charge any practice. Months earlier, the team had arranged for only each practice's own token to be able to bill.

That earlier choice explains the symptom. In Linked billing, a Claude API beta where customers pay through their own Claude organization, the app's operator service account can normally keep billing linked customers after it replaces another one. The exception is an app with operator-only authentication turned off. Then only customers' own access tokens can bill, so requests made as the new operator can't.

Tokens held from before the change also stop billing shortly after it. The team needs the back end authenticating as the new account, which must be a member of the app's default workspace, and each practice whose tokens it uses must link again.